# Reference card: what a middleware does and what the Anthropic PHP SDK does next

A middleware in the Anthropic PHP SDK receives the outgoing request and `$next`, which runs the remaining middleware and sends the request. The table pairs each action with its consequence.

| The middleware… | Consequence |
|---|---|
| calls `$next` once | The request is forwarded. |
| never calls `$next` | Its own response, such as a cached one, is returned. |
| calls `$next` several times | Follow-up requests go out, as in a custom retry. |
| replaces a 4xx or 5xx response | The replacement is what it returns up the chain. |
| throws `Anthropic\Core\Exceptions\RetryableException` | The attempt is retried; with no retries left, the exception is thrown unchanged. |
| throws a PSR-18 `ClientExceptionInterface` | It is handled as a connection error and surfaces as `APIConnectionException`. |
| throws any other exception | The calling code gets it unchanged. |

Three ordering facts sit behind these rows.

The retry loop is outside the chain. One method call can therefore run the same middleware more than once: once for each HTTP attempt, retries included.

Typed exceptions come after the chain. `$next` yields a response whatever the HTTP status, and the SDK throws its typed exceptions only once every middleware has returned, which leaves room to inspect or replace an error response.

Authentication is at the deepest point. Access token refresh, and signing or authorization for cloud platforms, take place in the innermost `$next`. Edits made by middleware come before the signature, and each additional `$next` call is signed again.